Claude Code has three good starter tasks for a user's first 10 minutes, and none needs any setup. The first is fixing something annoying: "the test in [file] is flaky — figure out why". The second is getting oriented in code you didn't write: "walk me through how [module] works". The third is a sanity check before pushing: "look at my working diff and tell me what looks risky". Substitute a real file or module from your repo for the bracketed words.